When an engineer authenticates Claude Code using a Developer API key from Claude Console, or runs Claude Code through a cloud platform, that usage is absent from the organization's compliance export. Its absence does not signal a fault in the integration. Anthropic's Compliance API does not capture Claude Code usage under either arrangement, whichever cloud platform is involved.